Switching clouds does not change the maturity level of keeping Claude's thinking valid after a conversation is compacted, that is, after the API replaces older messages with its own summary. Amazon Bedrock marks it Beta, as do Claude Platform on AWS, Azure-hosted Microsoft Foundry, Anthropic-hosted Microsoft Foundry, Claude Models on Google Cloud (Google managed), and the Claude API itself. In every one of those places, a single API is named for compaction and preserved thinking, and that is the Messages API.